Halfway through a long migration in a regular `claude` session, Ravi, a database developer, realizes it no longer needs his attention. He wants it listed beside the tasks he already has running in the background, without starting over.

Claude Code can move an open session into agent view, its research-preview screen for background sessions. Ravi can run this inside the session:

```text
/bg
```

Alternatively, pressing `←` on an empty prompt backgrounds the session and opens agent view in one step. The migration keeps running and appears as a row alongside the sessions he dispatched.

The two methods differ in a fresh session with no messages yet. There, `/bg` asks him to send a message first, while `←` works right away.